# `scoped_api_key_updated` (Claude Compliance API activity type)

`scoped_api_key_updated` records that a scoped API key was renamed or that its activation state changed. Anthropic's Compliance API returns it from `GET /v1/compliance/activities`. The required `api_key_id` string is the tagged ID of the updated key. An optional `updates` array describes the changes, and each entry has three fields:

- `type`: the key field that changed, one of `"activation_state"`, `"name"` or `"unspecified"`.
- `previous_value`: a string.
- `current_value`: a string.